# How to get Voyage AI embeddings through AWS Marketplace

Text embeddings are vectors of floating point numbers that represent strings, and Anthropic does not offer an embedding model of its own. Its preferred provider is Voyage AI, whose embeddings are also available on AWS Marketplace. The embeddings guide in the Claude Cookbooks (`third_party/VoyageAI/how_to_create_embeddings.md` in `anthropics/claude-cookbooks`) divides AWS access into two steps: first subscribe to the model package, then deploy it.

## Step 1: Subscribe to the model package

1. Open the [model package listing page](https://aws.amazon.com/marketplace/seller-profile?id=seller-snt4gb6fd7ljg) and select the model you want to deploy.
2. Click *Continue to subscribe*.
3. Read the *Subscribe to this software* page carefully. Click "Accept Offer" only if you and your organization agree with the standard End-User License Agreement (EULA), the pricing and the support terms.
4. Select *Continue to configuration* and choose a region. The page then shows a Product Arn, which is the model package ARN that Boto3 needs in order to create a deployable model.
5. Copy the ARN that corresponds to the region you chose.

## Step 2: Deploy the model package

For deployment, the guide recommends continuing in SageMaker Studio with a provided notebook, `deploy_voyage_code_2_sagemaker.ipynb`, which lives in the `notebooks` folder of the `voyage-ai/voyageai-aws` GitHub repository.

1. Create a JupyterLab space in SageMaker Studio.
2. Upload the notebook to that space.
3. Continue from inside the notebook, using the ARN copied in step 1.